With the `admin` feature enabled, the Anthropic Rust SDK gains support for the Admin API. The SDK is Anthropic's beta async library for the Claude API, published as the `anthropic` crate, and `admin` is a Cargo feature, meaning an option that you turn on when you add the dependency. The command is:

```bash
cargo add anthropic --features admin
```